An empty credit balance halts Claude API requests for a Console organization linked to a Claude Max, Ultra, or Team plan. When the organization has no credits left, requests stop until the next monthly API credits arrive, and usage is never charged to the Claude plan. Purchasing credits or turning on auto-reload on the Console Billing page (`platform.claude.com/spending/billing`) lets development continue. Organizations invoiced through Anthropic sales differ: their extra usage is billed as usual.